Which region, and what kind of key? For an AWS KMS key that Claude uses as a customer-managed encryption key (CMEK), the region is open: every AWS commercial region is accepted, with `us-east-2` the pick for lowest latency. The kind is fixed: a symmetric key whose usage is Encrypt and decrypt, confined to a single Region, with material originating in KMS. Those last two properties are found in the Create key wizard under **Advanced options**.